**A Mentoring Conversation: Prototype in Python, Ship in Another Language**

A junior developer had a Python prototype running against Claude Models on Google Cloud (Google managed) and showed it to a colleague:

```python
from anthropic import AnthropicVertex

client = AnthropicVertex(project_id="MY_PROJECT_ID", region="global")

message = client.messages.create(
    model="claude-opus-5-6",
    max_tokens=1024,
    messages=[{"role": "user", "content": "Hey Claude!"}],
)
print(message)
```

"It calls Claude Opus 5.6 on the global endpoint and authenticates with Application Default Credentials," she said. "Our project has data sharing turned on, which that model accepts as an alternative to approved zero data retention, so we avoid the 403. I installed the client with `pip install -U "anthropic[vertex]"`. What changes if production is TypeScript or C#?"

"The package," he answered. "TypeScript uses `npm install @anthropic-ai/vertex-sdk`, and C# uses `dotnet add package Anthropic.Vertex`. In C#, look for `AnthropicVertexClient` instead of `AnthropicVertex`."

She asked whether every language was a single package.

"Not all of them. PHP takes two in one command, `composer require anthropic-ai/sdk google/auth`, and exposes `Anthropic\Vertex\Client`. Ruby needs `bundle add anthropic` and then `bundle add googleauth`, and its class is `Anthropic::VertexClient`."

"And Rust?"

"Run `cargo add anthropic --features vertex`, followed by `cargo add tokio --features macros,rt-multi-thread`. The type there is `vertex::Client`."

She noticed that those names all contained the word client and wondered whether the pattern held everywhere. He pointed to the exceptions: Go reaches the platform through a function, `vertex.WithGoogleAuth()`, and Java through `VertexBackend`.